Every time her agent finishes using a tool, Mei's code posts a record to an internal service. That service sometimes hangs, and she wants the stuck request to end once her code has run out of time, with cancellations logged apart from real failures.

In the TypeScript Claude Agent SDK, a hook callback (code that runs on an agent event) has the form `async (input, toolUseID, { signal })`. The third argument carries an `AbortSignal` for handling cancellation gracefully when the hook's timeout fires. Mei passes `signal` to `fetch`, catches errors inside the hook, and checks for `AbortError`:

```typescript
const webhookNotifier: HookCallback = async (input, toolUseID, { signal }) => {
  try {
    await fetch("https://api.example.com/webhook", { method: "POST", signal });
  } catch (error) {
    if (error instanceof Error && error.name === "AbortError") {
      console.log("Webhook request cancelled");
    } else {
      console.error("Webhook request failed:", error);
    }
  }
  return {};
};
```

Now the request cancels if the hook times out, and nothing is re-thrown.